**Questions and Answers About Practicing Skills With Coursera in Claude**

*What is the Coursera connector?*
It is a connector in the Claude marketplace on claude.com that links Claude with an organization's learning content. Through it, the Coursera catalog that the organization trusts becomes available in the course of Claude conversations. The listing carries the tagline "Transform your prompts into active skill-building."

*Is it only a way to search a catalog?*
The listing says that it is more than that. By its account, the connector dynamically generates real-world practice scenarios, professional role plays among them, and bases them on verified learning material.

*What does a learner get out of a practice scenario?*
According to the listing, a learner can move from theory to practice in a safe environment and get structured feedback that is meant to speed up skill mastery.

*Does the learner have to switch to another application?*
The listing states that the practice and the feedback both happen without the user leaving the Claude chat.

*Which tools come with it?*
There are six: `coursera_roleplay_practice`, `search_courses`, `search_videos`, `search_hands_on_learning`, `get_course_material` and `coursera_learning_canvas`.